"Command channel transfer message is 'missed'" is a pitfall described in the Zoom Video SDK web troubleshooting guide, which belongs to the partner-built Zoom plugin in the GitHub repository anthropics/knowledge-work-plugins. It is item D among the guide's real-world integration pitfalls for custom waiting room flows, where a customer waits in one session and is then moved to a main session. Its symptom is that Admit is clicked but the customer does not transfer. The guide says these pitfalls came up in production-style waiting-room to main-session transfers.